**Added `.limit(20)` to my Claude stream in Java to preview the first few events, and now `accumulator.message()` throws. Why?**

The limit stops consumption early, and `MessageAccumulator.message()` in the Anthropic Java SDK throws unless the stream was read all the way to its end. The accumulator is the helper that builds the final message from streaming events, and it returns that message as a `com.anthropic.models.messages.Message` only after the whole stream has been consumed.

Remove the limit so that every event passes through, then ask for the message:

```java
MessageAccumulator accumulator = MessageAccumulator.create();
try (StreamResponse<RawMessageStreamEvent> streamResponse = client.messages().createStreaming(params)) {
    streamResponse.stream().forEach(accumulator::accumulate);
}
Message message = accumulator.message();
```

Any code path that abandons the stream partway should avoid calling `message()` afterwards, since it will hit the same exception.